**What kinds of apps has Anthropic written build guides for?**

*Product manager here, scoping our first Claude project. Before we brainstorm from scratch, I'd like to see which applications are already well covered.*

Five use cases have in-depth production guides in the Claude Platform documentation:

1. Ticket routing: classifying and routing customer support tickets at scale.
2. Customer support agents: intelligent, context-aware chatbots.
3. Content moderation: content filtering and general moderation.
4. Legal summarization: extracting key information from legal documents to expedite research.
5. Commerce agents: shopping and merchant agents built from an open-source blueprint.

They are grouped under "Guides to common use cases." If your idea matches one of the five, have your engineers read that guide first, since it explains how to build that use case with Claude.